**Tried to look up a model's allowed retention modes on `bedrock-runtime` for our ZDR account and found nothing to call. Wrong endpoint?**

Yes. The request that AWS's data retention guide lists under "Check a model's effective mode and allowed modes" exists only on the `bedrock-mantle` endpoint. The guide is at https://docs.aws.amazon.com/bedrock/latest/userguide/data-retention.html.

In the Amazon Bedrock setup for zero data retention (ZDR), send it for each model you use other than Claude Fable, before you change the retention mode. If `allowed_modes` includes `none`, the account can use that model with ZDR. If it doesn't, keep the current mode and contact your Anthropic account team. A model that the request can't find might be offered only on `bedrock-runtime`, and you test it after setting the mode. For an account or project that serves Claude Fable, don't change the mode, and contact the account team.